**Design note: incident automation for Claude Enterprise spend and access**

An incident bot for a Claude Enterprise organization may make two temporary changes for a responder: a higher spend cap through the Spend Limits API and, where needed, broader access through group membership. The incident management system should control the raise. One workable gate is to require the ID of a live incident with the member assigned to it.

**Access is prepared in advance.** Provision an incident-responders group ahead of time, with a custom role that grants the extra access. During the incident, the bot only adds the member. In the Python SDK, under the `client.beta` namespace:

```python
client = anthropic.Anthropic()

member = client.beta.organization.rbac_groups.members.add(
    "rbac_group_01UvWxYzAbCdEfGhIjKlMn", user_id="user_01AbCdEfGh"
)

print(f"user_id: {member.user_id}")
print(f"rbac_group_id: {member.rbac_group_id}")
```

The returned object carries `user_id` and `rbac_group_id`.

**Spend is raised member by member.** The group cannot serve as a programmatic spend lever, because the Spend Limits API writes only per-user overrides, which are limits on a single member. Defaults for groups, seat tiers, and the organization are configured in claude.ai Organization settings. The bot therefore records each responder's cap and then raises it individually.

**Closure reverses both changes.** When the incident system marks the incident closed, the bot rolls back the spend cap and takes the member out of the group with `DELETE /v1/organizations/rbac_groups/{rbac_group_id}/members/{user_id}`.